One to two hours on the calendar is the suggested opening commitment for someone starting to choose a research problem systematically. In that same first week, the researcher collects their background, goals and constraints, starts on the ideation skill called Intuition Pumps (Skill 1), and lets Claude know where they are starting from. These first-week steps are the advice of Skill 9, the Meta-Framework that runs the complete workflow of the scientific-problem-selection skill in the bio-research plugin from Anthropic.